**Federated agent access page (Claude Tag)**

The **Federated agent access** page sits under **Claude Tag** in the admin settings sidebar, at claude.ai/admin-settings/claude-tag/federated-cloud-access. Its **Gateways** section is where you connect a gateway, meaning a service you run between Claude and your internal systems that accepts Claude's short-lived identity tokens. Two kinds of user can connect one: an organization Owner, or an admin who has full Claude Tag management permission.